**Does trimming my agent's final answer from two lines to one actually move the bill? It feels too small to matter.**

It made a measurable difference in Anthropic's test. The job was triaging 20 issues on Claude Sonnet 5, with prompt caching on and thinking left at the model's default. The original instruction asked for two lines, a label and a summary of one or two sentences. The shorter one asked for a single line holding a decision, a label and a brief reason.

Averaged over three runs per instruction at list prices, the one-line answer used 39% fewer output tokens and cost 13% less per run than the two-line original. Only the final-answer format was targeted, which makes it a cheap edit to try on your own workload.